A full campaign set (blog post, landing page, three emails, ad copy at three lengths) plus a list of gaps in the brief can come from one request in Claude Cowork. Point Claude at the folder with your brief, guidelines and best examples, then use Claude Academy's recommended on-brand content prompt:

```
Draft the content set for this campaign: a blog post, landing page copy, a three-email sequence, and ad copy in three lengths. Hold our voice and the approved messaging exactly, and note anywhere the brief was thin so I know what to fill.
```